Claude Code was being trialed by StubHub's engineering team at the time of Anthropic's StubHub case study, with the aim of helping developers write, edit and fix code. Customer support was still the ticket marketplace's primary use case for Claude. The case study calls the combination a dual AI approach, one that increases employee productivity while transforming customer experiences.